**Decision Guide: Picking a Skill from Semrush Skills - Automations.app**

The Semrush Skills - Automations.app plugin in the Claude marketplace lists six skills as included: `semrush-api-budget-review`, `semrush-backlink-audit`, `semrush-backlink-gap`, `semrush-keyword-gap`, `semrush-keyword-research` and `semrush-on-page-opportunities`. The questions below cover three of them, going by what the plugin's listing says each does.

**Are you holding Semrush Backlink Audit findings and deciding what they mean?**
Choose `semrush-backlink-audit`. It reviews those findings and tells suspicious signals apart from evidence that requires escalation to an expert. A backlink is a link from another website to yours.

**Do you want to plan a Semrush Backlink Gap analysis?**
Choose `semrush-backlink-gap`. Besides planning the analysis, it qualifies relevant referring domains, the sites that links originate from, by manual review. That qualification sits outside automated outreach.

**Do you have ideas from Semrush On Page SEO Checker and need an order for them?**
Choose `semrush-on-page-opportunities`. Four criteria drive its prioritization: intent, user utility, competitor evidence, and first-party performance.

The first two choices share a subject, so the verb in your task is the quickest way to decide. Reviewing audit findings points to the audit skill, and planning a gap analysis or qualifying domains points to the gap skill.